"Can we copy these files across as they are and call the job finished?" A new engineering manager puts the question to his platform team after finding a pair of example configuration files for Claude Code.

He cannot treat the work as done. The HIPAA settings example in the anthropics/claude-code repository (`examples/settings/README-hipaa.md`) opens with a warning about its two files, `settings-hipaa.json` and `managed-mcp-hipaa.json`: "They are a sample that we recommend as a starting point." It then leaves two duties with the organization. One is deciding what its own environment needs. The other is confirming that its configuration meets those needs.

In practice, the manager's team starts from the sample, works out its own requirements, makes the edits listed under "Edit before you deploy", and verifies the result itself. Several placeholders, including the organization ID and the proxy address, have to be changed before deployment.